The lead of a small research software group is checking whether his people can use the Claude Code screen that tracks parallel sessions. Some members have individual Pro or Max subscriptions, a partner lab is on Enterprise, and one contractor works through the Claude API. That screen is agent view in the Claude Code CLI, and Anthropic's May 11, 2026 changelog entry lists the plans it covers: Pro, Max, Team, Enterprise, and Claude API. Everyone he named falls under one of these. The same entry states that agent view is a research preview on those plans, which he can note when he tells the group. Members can try it by running `claude agents` or pressing the left arrow from any session.